**Briefing: the UI Theme Designer plugin**

UI Theme Designer is a plugin that appears in the Claude plugin marketplace, at claude.com/marketplace/plugins/ui-theme-designer. Its listing describes it as a general plugin for coding agents that work with two bodies of SAP material. The first is the set of SAP Help pages for UI theme designer. The second is the SAP Design System, and the listing states that this includes SAP Fiori design tokens.

The plugin shares its name with the subject it supports. "UI Theme Designer" is the plugin, while "UI theme designer" is the topic of the SAP Help pages that the agent works with.

**What it contains**

Two skills are bundled in the plugin, and each handles its own kind of question.

1. One skill gives how-to answers and conceptual answers about UI theme designer on BTP.
2. The other skill answers questions about the SAP Design System and SAP Fiori design tokens.

**Scope of the design-token skill**

The listing spells out what the second skill covers: theme parameters, and component-level parameter usage. It names three places where that usage is covered:

- UI5
- UI5 Web Components
- Fundamental Styles

A coding agent with the plugin installed therefore has one skill for working with UI theme designer on BTP and a separate skill for the design system, its tokens and the way components use theme parameters.